**Two surprises in the first ten minutes**

An aquarium's developer is testing a script that writes exhibit captions. Seconds after an administrator grants access, her first request returns a permission error.

For Claude Models on Google Cloud (Anthropic managed), that error has two checks. `claude.googleapis.com` must be enabled on the project being called, and the caller must have `roles/claude.user` or `roles/claude.admin` on that same project. Both hold in her case, so she waits briefly, because a new grant or a newly enabled service can take a moment to apply. Her retry succeeds.

She then asks the administrator to look at the Usage page in the Claude Console, and it shows no data. This can be a delay as well, since usage data can take a few minutes to appear there.